**Q: We're about to enable malware checks on skill uploads in our Claude Enterprise organization, and I'm worried about slowing people down. How long does each one take?**

Most scans finish in about one to two minutes. Skill and plugin scanning, which checks third-party skills and plugins for malicious content when they're uploaded or edited, runs in the background. Claude also caches results, so if the same skill is uploaded a second time, the result comes back almost instantly. The cache has a practical consequence: uploading an unchanged skill again gives you the same result as before.